Can a project measure what each Claude API task costs if nobody ever wrote an eval for it? It can, at a price. The developer agrees to an expected spend, then a representative set of real requests is run again through the API. For each task, the regular input, output, cache-write and cache-read tokens are added up, each at its own rate. This replay of real requests stands in for the eval in a paid baseline run, and it is billed as real API usage.